**Say I cache a 200,000-token manual on Claude Sonnet 5.5. What do the write and the later reads actually cost me?**

Prompt caching has separate rates for writing to the cache and reading from it. For Claude Sonnet 5.5:

| Operation | Rate per million tokens | 200,000 tokens |
| :--- | :--- | :--- |
| Base input | $2 | $0.40 |
| 5-minute cache write | $2.50 | $0.50 |
| 1-hour cache write | $4 | $0.80 |
| Cache read | $0.10 | $0.02 |

Either write costs more than sending the manual as ordinary input, while each read costs far less. Your manual easily clears the minimum cacheable prompt length, which is 512 tokens on Claude Sonnet 5.5. The $0.10 read rate is this model's price, and cache read pricing differs by model.